**tres-asc845-swap-reprice-skill**

The tres-asc845-swap-reprice-skill is one of the skills in the TRES Finance plugin for Claude Code, which is found in the GitHub repository anthropics/claude-plugins-community. It reprices the legs of swap transactions recorded in TRES Finance, following ASC 845 (Nonmonetary Transactions). The goal of the repricing is that the clearing accounts used for swaps net to zero, with no residual balance left over.